A developer builds an agent that sorts incoming support emails, which are written by strangers and could carry hostile instructions. She has cut off internet access for its command-running pods and wants to tell her team that nothing can get out.

On self-hosted Claude Managed Agents on Kubernetes, that setting is `egress.mode: closed`, and it doesn't seal a sandbox completely. A `closed` sandbox still reaches your server, so code that carries its own key or token for that server can store data there.

Two checks come before agents do real work. First, confirm that pings are blocked, because some network plugins let them bypass network policies. Second, keep sandboxes off cluster DNS, since a policy that grants it to all pods lets data leave in lookups. After that, read about the mode's other limits in the documentation that ships in your release's archive.